**Onboarding conversation: a new engineer learns to sort Claude offerings**

*The team offers its customers, called end customers, Enterprise Frontier Safeguards (EFS) with products built on Claude.*

**New engineer:** Our shopping assistant has a text box. Doesn't that make it promptable?

**Mentor:** Promptable needs two things, open-ended instructions and open-ended output. Shoppers ask in their own words, but they get only our listings. The output is limited, so it's non-promptable, provided that the product enforces the limit.

**New engineer:** What are the other reference cases?

**Mentor:** A meeting recap is the reverse: we write the instructions and people get a summary. A fraud check limits both sides, since someone makes a purchase and sees "approved" or "declined." Those are non-promptable too. A coding assistant is promptable, because people ask for anything and get Claude's code.

**New engineer:** Suppose we built an assistant only for legal research.

**Mentor:** A narrow field doesn't help. If end customers ask in their own words and get Claude's answers as written, it's promptable.

**New engineer:** My first ticket lets shoppers paste links.

**Mentor:** That's a new kind of content, like file uploads, so classify the offering again before making the change. Do the same before adding a chat box, a custom instructions field, or an API, before showing Claude's output where only our data appeared, and before letting people edit or extend a result by prompting.

**New engineer:** And if I can't decide?

**Mentor:** Contact our Anthropic account team before going live. Tell them what end customers can enter, what they see, and how we enforce the limit. Treat the offering as promptable until they answer.